**What the Anthropic TypeScript SDK's tests talk to**

Three stand-ins take the place of a real endpoint in the test suites of the Anthropic TypeScript SDK: recorded fixtures, a mocked `fetch` and the mock server. Some tests in anthropics/anthropic-sdk-typescript do reach a real endpoint, for instance `packages/google-cloud-sdk/tests/live.test.ts`. These are skipped by default and run only when this is set:

```sh
ANTHROPIC_LIVE=1
```